The Claude Tag API for Bundle plugins governs selection, meaning which plugins a Claude Tag Bundle loads for Claude in Slack. It is a good fit when you keep that list under version control, when a pipeline should hand a plugin to a team, or when a plugin has to stop loading. A plugin's contents are outside its reach: uploading a plugin or changing what it contains goes through the Plugins API. The Claude Tag API is in beta and offered to Claude Enterprise organizations only.